School starts in two weeks, and a district's bus-routing assistant can't afford surprises on the first morning. It runs on Claude Fable 5.1, and its developer wants proof beforehand that Claude Fable 5.2 won't reject ongoing conversations.

The risk is the prefix check: Claude Fable 5.2 returns a 400 error when `system`, `tools`, or earlier messages change mid-conversation and thinking blocks are sent back afterward. Anthropic's test for prefix check failures finds those edits before production traffic moves. Run it against the model in use now, Claude Fable 5.1 or Claude Opus 5.5.

One case needs a second run. If the assistant uses the MCP connector without pinning the server's tool list, test against `claude-fable-5-2` as well. A tool list that changes between requests counts as an edit for Claude Fable 5.2 thinking blocks, but not for Claude Fable 5.1 or Claude Opus 5.5 blocks.